Where can a Mythos model reason after a tool returns? Claude Mythos 5.1 can on the Claude API, Amazon Bedrock, Amazon Bedrock (bedrock-runtime) and Claude Models on Google Cloud (Anthropic managed). Among those four, Claude Mythos 5.2 is missing from Amazon Bedrock, Claude Mythos 5 is missing from Amazon Bedrock (bedrock-runtime), and Claude Mythos Preview is listed on the Claude API alone. Claude Platform on AWS includes none of them. These lists describe support for interleaved thinking, the feature that places thinking between tool calls.